A new hire at a furniture retailer is documenting the agent that checks delivery slots on carrier websites. One line of the README template asks how long the data sent to each outside service is kept, and she isn't sure what applies to page captures.

The agent runs on Claude's browser use tool (`browser_toolset_20260801`), a client-side tool: the retailer's application performs the browser actions, and Anthropic does not. Whatever the application hands back to Claude, such as screenshots, page text and tab state, becomes API request content. It therefore follows the standard retention policy. For an organization with a zero data retention (ZDR) arrangement, that arrangement governs it instead, because the browser use tool is ZDR eligible. The eligibility has a condition: restrictions apply to Covered Models. Eligibility alone doesn't change retention for the retailer, since the standard policy holds when no ZDR arrangement exists.